Compaction triggers and `max_tokens` values set for Claude Opus 4.6 or earlier need rechecking on Claude Fable 5.2, because the same text can take more tokens. Recount the prompts first, and then revisit both. The limit is written `maxTokens` in the Java and PHP SDKs and `MaxTokens` in the C# and Go SDKs. Applications that send images should budget for their higher resolution and token cost, and should update any code that rescales coordinates.